**Q: I'm just starting on MCP. Is there a short list of the ways a client and server actually talk to each other?**

Yes, and it has three entries. Revision 2026-07-28 of the Model Context Protocol (MCP) specification defines the core protocol's message patterns, meaning the ways a client and server combine JSON-RPC requests, responses, and notifications into interactions:

1. **Request and Response**: the client sends a request, and the server returns a result or an error.
2. **Multi Round-Trip Requests**: the server needs client input to finish, so it answers with an `InputRequiredResult` and the client retries with `inputResponses`.
3. **Subscribe and Notify**: the client sends `subscriptions/listen` and gets a long-lived stream of change notifications.

All core protocol features in that revision are built from these three.